Because an interrupted Claude Managed Agents session runs on to a safe boundary, the moment the send call returns says nothing about whether it has stopped. An idle event alone is not proof either, since a `stop_reason.type` of `'requires_action'` means the agent is waiting on the client. The session is done when it terminates or idles for any other reason. Draining the stream after `user.interrupt` checks exactly that, as this TypeScript loop shows:

```ts
for await (const event of stream) {
  if (event.type === 'session.status_terminated') break
  if (event.type === 'session.status_idle' && event.stop_reason.type !== 'requires_action') break
}
```